"Will this catch every event we missed?" a team lead at a telecom reseller asks the developer who built the nightly comparison. The accurate answer is no.

The daily Security posture check compares attestation activities stored from the Activity Feed of Claude Platform's Compliance API with the current results of the Security posture endpoint. It has one blind spot: it cannot find a missing activity for an attestation that the response leaves out on an automatic control. The response gives no sign of such an attestation, or it shows only the `status` `failed`. That value looks like the status the automatic check gives, so the comparison cannot tell the two apart. A clean run therefore does not show that the store holds the activities for those attestations.